Authors used to wrapping prompt text in tags such as `<task>` need to drop the habit at the top of a custom Agent Skill for the Claude API. The ban on XML tags covers both YAML frontmatter fields in `SKILL.md`, so moving tagged text from one field to the other does not help. Those fields are `name` and `description`. The second must also have some content and fit within 1,024 characters.